Filters such as dropdowns and date pickers trigger chart updates in an interactive HTML dashboard. For those filter-triggered updates, the performance advice is to pass `'none'` as the argument rather than calling `Chart.update()` with nothing in the parentheses. That guidance belongs to the build-dashboard skill in the data plugin of Anthropic's knowledge-work-plugins repository, and the recommended form of the call is this:

```javascript
Chart.update('none')
```